**Q: Security engineer here. What happens to a credential after an admin adds it to a Claude Tag channel, and what limits Claude's outbound traffic?**

When an admin adds a connection to a channel's profile in Claude Tag, the credential is stored independently and mapped to that channel's identity, the identity Claude acts under in that channel. At request time, the credential is injected at the network boundary. Outbound traffic is limited to what admins permit: anything headed to a host that an admin hasn't allowed is blocked outright. Anthropic describes these controls as part of agent identity, Claude Tag's access model.